**Vendor shortlist memo: three stakeholders, seven Claude integrations**

Our Claude Console organization wants visibility into Claude API usage and cost. Seven observability platforms offer ready-to-use integrations that provide dashboards, alerting and analytics with no custom code on our side. This memo matches them to the people who asked.

*The reliability group* wants to watch the system while it runs.

| Partner | What it offers |
| --- | --- |
| Datadog | LLM Observability, with tracing and monitoring done automatically |
| Grafana Cloud | An agentless integration that ships with dashboards and alerts |
| Honeycomb | Advanced querying and visualization by way of OpenTelemetry |

*The FinOps group* wants to understand and predict spend.

| Partner | What it offers |
| --- | --- |
| CloudZero | A cloud intelligence platform that tracks and forecasts costs |
| Harness | A FinOps platform for managing cloud and AI costs |
| Vantage | A FinOps platform for observing LLM cost and usage |

*The project office* wants to know which piece of work consumed what. Tempo attributes usage and cost to Jira work items, which is the view it described.

*The in-house alternative.* We could also read the data ourselves through the legacy Usage and Cost API, which requires Admin API credentials. Today our internal ledger is built by adding up the token counts in API responses. The Usage and Cost API returns precise token counts and usage patterns for the organization, so we would no longer depend on that tally alone, and accounting could match internal records against Anthropic billing. Any new code for this should target the Usage and Cost Analytics API (beta), which is the recommended choice for new integrations.